**Q: What ID should I match on to find the default workspace in Claude's usage and cost reports? My other workspaces all have `wrkspc_` IDs.**

Match on `null`. The legacy Usage and Cost API for Claude Console organizations gives usage and costs attributed to the default workspace a `null` value for `workspace_id`. This holds in both `/v1/organizations/usage_report/messages` and `/v1/organizations/cost_report`.

So when you request costs with `group_by[]=workspace_id` for a chargeback report, a row with a `null` workspace is real spending by the default workspace, not missing data. Label it accordingly in your code, and check that a join against your list of workspace IDs doesn't discard it.